A developer may want `bash` calls confirmed first while `read` calls proceed freely, or may want the server to evaluate every call to a tool. Claude Managed Agents (beta) supports all three treatments per tool: no confirmation, required confirmation and server evaluation. The setting sits in the tool's entry within the `configs` array of `agent_toolset_20260401`. Its name is `permission_policy`, written `PermissionPolicy` in C# and Go and `permissionPolicy` in Java and PHP.